Amazon Bedrock's `bedrock-runtime` endpoint offers thinking titles in beta through the Messages API. These are brief streamed lines that state what Claude is working on as it reasons. The models listed without a caveat are Claude Fable 5.2, Fable 5.1 and Fable 5; Claude Mythos 5.2 and Mythos 5.1; Claude Opus 5.6, Opus 5.5, Opus 5, Opus 4.8 and Opus 4.7; Claude Sonnet 5.6, Sonnet 5.5 and Sonnet 5; and Claude Haiku 5.5. Claude 4.6 and earlier models on this endpoint might reject the beta header with a 400 error.